**Did the OAuth fix take effect?**

You added a tunnel route for the authorization server and updated the Tunnel OAuth configuration, hoping to fix a Claude Enterprise MCP tunnel connector that never connected after browser sign-in. To verify the result, run a sign-in and look for an incoming token request followed by a reply from the authorization server. The place to look for both is the tunnel proxy's log.